The `doc:` keyword takes a string and attaches it as the description of a field in a Claude Ruby SDK model. Those models are `Anthropic::BaseModel` subclasses that define schemas for structured outputs, in which Claude's response follows a JSON schema. Adding descriptions makes the schema output more informative.

```ruby
class FamousNumber < Anthropic::BaseModel
  required :value, Float
  optional :reason, String, doc: "why is this number mathematically significant?"
end
```

The keyword comes after the field's name and type. In this class only `reason` carries a description, here phrased as a question.